`sshHostAllowlist` names the hosts that Claude Desktop may connect to for SSH remote sessions. Once a device with a managed profile or registry policy moves to an Enterprise Admin Console organization, the profile's list stops counting. The console's list applies instead. If the console shows the key as **Not set**, Claude Desktop uses the list in Claude Code's managed settings on the device. At each launch, until the app has downloaded the console's configuration, the list in Claude Code's managed settings on the device is the one in force.